**Checking before I set up a machine for the bio-research plugin's GEO/SRA download workflow: Python and network access are the must-haves, and the pip packages are optional. Do I have that straight?**

You do. The GEO/SRA data acquisition workflow in the nextflow-development skill, which downloads raw sequencing data and prepares it for nf-core pipelines, requires Python 3.8+ and network access to both NCBI and ENA.

Two Python libraries are listed as optional. The `requests` library is optional but recommended. The `pyyaml` library is optional and is used for the genome config. One command installs both:

```bash
pip install requests pyyaml
```

Of the two packages, `requests` is the only one that the skill's reference marks as recommended.